**Can I make the Code Review Plugin stricter or looser about which findings it shows me?**

You can, by changing the confidence threshold. Anthropic's Code Review Plugin scores each issue from 0 to 100 and by default discards those scoring below 80. The number is set in the plugin's command file, `commands/code-review.md`, in this line:

```markdown
Filter out any issues with a score less than 80.
```

Replace `80` with the threshold you prefer, which can be any value from 0 to 100. Because the line removes issues that score under the number, raising it lets fewer findings through and lowering it lets more through.